**The rate-limit recovery pattern, in Python**

The recovery pattern for a rate-limit 429 from the Claude Compliance API has three parts. Sleep for the seconds given in `retry-after`. If the header is missing, as when an intermediary strips it, use exponential backoff from 1 second, doubling up to 60. Then retry with the pagination cursor unchanged: the refused request returned no data, so the cursor from the last successful page remains correct. This Python helper picks the delay, with `attempt` starting at 0:

```python
def wait_seconds(headers, attempt):
    if "retry-after" in headers:
        return int(headers["retry-after"])
    return min(2 ** attempt, 60)
```